**Isn't an Anthropic admin credential a superset of a normal key?** *I figured admin means "can do everything", so my nightly audit script uses our Admin API key to pull the member list and then tries to have Claude summarize it. The second half fails.*

Admin access covers the organization, not model calls. An Admin API key doesn't work on the Messages API, the API that sends prompts to Claude, and neither does an OAuth token whose only scope is `org:admin`. Your summarizing step needs a credential that the Messages API accepts.

Swapping in a workspace-scoped API key for the whole script won't fix it either. The Admin API's `/v1/organizations/*` endpoints refuse workspace-scoped keys, so the member lookup would break. The single exception is `GET /v1/organizations/me`, which does accept one.